The Finance Email Labeler is an example TypeScript listener in the email-agent demo of anthropics/claude-agent-sdk-demos, and it presents two options. Option 1, commented as the current implementation, uses simple keyword heuristics:

```typescript
const hasFinanceKeywords = checkKeywords(email);
if (hasFinanceKeywords) {
  await context.addLabel(email.messageId, "Finance");
}
```

Option 2 is AI-powered and relies on `context.callAgent()` to ask a Claude subagent. It is commented as applying "when callAgent is implemented".